The non-lawyer warning in subpoena-triage, a skill in Anthropic's claude-for-legal litigation-legal plugin, is shown before any substantive response to a subpoena when the user's role is Non-lawyer. It names three legal risks in one sentence: "missing a deadline risks contempt, over-producing waives privilege, under-producing risks sanctions." The warning then asks whether the user has reviewed the matter with an attorney.